# How to run MLX or GPU-backed PyTorch on an Apple silicon Mac with Claude Science

Claude Science runs code in a sandbox, which limits what the code can reach. On an Apple silicon Mac, that sandbox blocks the Mac's GPU by default, so PyTorch falls back to the CPU and MLX doesn't work at all. You can turn the GPU on unless your admin requires a sandbox for Claude Code.

**Warning:** once the GPU is on, code can get out of the sandbox and do anything you can do on that Mac.

**In the Claude desktop app.** Select **Also let code use your GPU** at the moment you turn on **Run directly on this Mac**. If **Run directly on this Mac** is on already, switch it off and back on.

**With remote control, when that option is missing.**

1. Connect the Mac with remote control.
2. Say yes when setup offers to let code use the Mac's GPU, and yes again if it wants to restart Claude Science. A restart stops whatever code is running.
3. In the new chat, have Claude check that its code can use the GPU.

**If you answered the GPU question earlier.** Setup asks it a single time. To change your answer in either direction, press Ctrl+C in the terminal where you connected the Mac, open a new terminal window, and run:

```bash
rm ~/.claude/state/only-plugins/state/claude-science-mac-gpu.json
```

Connect again from that new window, answer the GPU question, and accept a restart if one is requested. Then check GPU access with Claude in a new chat.

**Over SSH.** For a Mac connected this way, ask Claude how to turn the GPU on.